Every attach of a Google Cloud Storage bucket to a workspace involves a comparison with the bucket's state at activation. In customer-owned storage for Enterprise Frontier Safeguards, a Claude Platform beta, Anthropic runs this check at each attach, not only the first one. The setting being compared comes from your setup file and should be left as that file configured it: the bucket's default encryption key.